**How an author alone, or nobody, can satisfy an approval rule**

In Claude Approvals (a GitHub pull request check in public beta for Team and Enterprise plans), an author can satisfy a rule with nobody else involved if the rule has `seats: 1`. A pull request from a person or a bot can merge with no human review at all under `seats: 0`. Getting a non-author to approve takes a policy rule that excludes authors. The people count behind both cases is the `seats` field in `.claude/approvals.yml`.